**Questions and answers about files made with `/build-dashboard`**

*Where does the skill come from, and how is it run?*
It ships in the Data Analyst plugin (`data`) in Anthropic's anthropics/knowledge-work-plugins repository on GitHub. The invocation is `/build-dashboard <description of dashboard> [data source]`.

*Is a server needed to view the result?*
No. The output is one self-contained interactive HTML dashboard, with charts, filters, tables and professional styling, and it opens directly in a browser.

*How does real data get into the file?*
With a data warehouse connected, the skill has Claude run the needed queries and embed the results as JSON in the HTML. Pasted or uploaded data is parsed and cleaned before being embedded as JSON.

*Where does that data sit in the code?*
The base template declares a `const DATA` array and hands it to a `Dashboard` class:

```javascript
const DATA = [];
const dashboard = new Dashboard(DATA);
```

The class tracks `rawData`, `filteredData` and `charts`. Its `init()` method runs `setupFilters()`, `renderKPIs()`, `renderCharts()` and `renderTable()`.

*What does `applyFilters()` do?*
It recomputes `filteredData` from `rawData`, then calls `renderKPIs()`, `updateCharts()` and `renderTable()`.

*What does the page look like?*
Content appears in cards with subtle shadows, using clean whites and grays with accent colors for data. System fonts are chosen for fast loading, and print-friendly styles are included. The markup is semantic HTML5 on a responsive CSS Grid or Flexbox layout, holding filter controls such as dropdowns, date pickers and toggles, KPI cards for headline numbers, chart containers, and a data table with sortable headers.